Setting the materiality definition, obtaining consents and drafting the representation (rep) about Material Contracts are three tasks that fall outside the work of building a disclosure schedule in Anthropic's corporate-legal plugin. The definition comes from the purchase agreement, needed consents are tracked rather than secured, and the schedule that the rep refers to is filled in without the rep being written. These are the stated limits of the `material-contract-schedule` skill in the repository anthropics/claude-for-legal.